Two causes deserve attention when an MCP tunnel fails to connect: a bad `TUNNEL_TOKEN` (absent, expired or miscopied) and blocked outbound TCP/UDP traffic to the tunnel edge on port 7844. While reading cloudflared logs for this research preview feature of Claude Platform, you may also meet a message that only offers QUIC tuning guidance and does not indicate an error. That message is the warning about UDP receive buffer sizes.